The USAFacts Government Data Connector, which links Claude to government data maintained by USAFacts, is invoked with a short phrase. Its Claude marketplace listing tells users to start any prompt with "use usafacts" and then ask their question. For example, a user could write:

```
use usafacts What's the national debt, and how fast is it growing?
```